A contractor named Tomasz is helping a small game studio set up its Claude API organization. He has learned that managing service accounts takes a particular kind of credential, and he asks the studio's lead where that credential comes from.

The Claude API's Service Accounts endpoints need an OAuth access token with the `org:admin` scope, and there are two places to get it. The first is a login command:

```
ant auth login --scope org:admin
```

The second is a workload identity federation (WIF) rule. Anthropic's API documentation points to a guide titled "Manage WIF with the Admin API" for more on this.

A token from either route meets the requirement for calls such as `GET /v1/organizations/service_accounts`. An Admin API key does not, because those endpoints reject Admin API keys.